**A "normalize" pass over Claude API history**

A "normalize" pass rewrites stored messages into a canonical form, much as a trip through ORM objects or dataclasses does. Four things tend to drift on the way: interior whitespace, number formatting, key coercion, and whether content is shaped as a string or as blocks. On models with preserved thinking, including Claude Fable 5.1 and Opus 5.5+, the API checks each replayed `thinking` block against the conversation that produced it and tolerates only a specific listed set of differences. Drift outside that set is an edit and invalidates the reasoning that follows it.